**I ran a reserve review with Claude in Cowork, then opened the workbook in Excel. Won't the sidebar already know what we found?**

No. Claude for Excel starts a conversation of its own, separate from the one where you ran the review. Before switching, ask Claude for a one-paragraph brief containing the sheet references and formula flags. Then paste it into the Claude for Excel sidebar with the workbook open. Claude Academy's example brief reads:

```text
Q1 reserve review — IBNR up $9.6M, ultimate up $6.4M.

Three formula fixes: Triangles!K47 (hard-coded LDF), Roll-forward!E22 (wrong column ref), BF Method!D38 (tail not flowing). Walk me through each, show me the corrected number, then re-run the reserve walk so I can see the clean ultimate.
```